Samir, a sales rep for a packaging supplier, asks the assistant in Slack to draft a follow-up note. He has scheduled nothing, so the answer puzzles him:

> Claude Tag is unavailable because Routines aren't enabled for your organization. Admins can manage Routines at claude.ai → Admin settings → Capabilities → Remote sessions.

This reply comes from Claude Tag, which handles mentions of Claude in Slack, and it concerns the organization's settings. "Routines" is the reply's name for scheduled tasks. Either the **Scheduled tasks** switch is off for the organization, or a restriction on the organization blocks Claude Tag. Anyone who mentions Claude in a channel or DMs it gets the same reply, and Claude does no work, so moving to a DM won't help Samir. He should ask an admin to check the **Scheduled tasks** switch under **Organization settings > Capabilities**.